`/config` in Claude Code began saving its settings, such as theme, editor mode and verbose, to `~/.claude/settings.json` in version 2.1.119 (April 23, 2026). Along with persisting to that file, those settings started participating in project/local/policy override precedence, so a value picked in `/config` became subject to overrides from project, local or policy settings.